**I assume I have to wait for a Claude Enterprise survey to finish before I can see any answers. Is that so?**

That assumption is mistaken. Responses to in-app surveys in Claude Enterprise appear on the survey page as they arrive, so results build up while members are still answering. Admins can also export the responses to a spreadsheet. In-app surveys are the short cards that members see after a reply in the tool they're working in, and they collect the team's own view of its work with Claude. The survey page gives a running picture of that feedback, and the export gives admins a copy to work with in spreadsheet form.